At a robotics company with a third-party (3P) deployment of Claude Desktop, the administrator keeps work organized with a policy that lists the folders people may use as workspaces. Many engineers run Code sessions on a shared Linux build machine over SSH. After an update, one of them asks why a directory on that machine now falls under the list.

Claude Desktop v1.22209.0 (2026-07-16) updated the allowed workspace folders policy for 3P deployments so that it also applies to Code sessions on SSH hosts. For those sessions the policy is evaluated against the folders on the remote host. The paths that count are therefore the build machine's paths, not those on the engineer's laptop. The administrator should review the policy and include the remote folders where engineers are expected to work.